An expired prompt cache in the middle of an agent task often has a simple explanation: a command was still running when the cache's time ran out. Claude Opus 5.6 can be more prone to launching lengthy commands and tests, so the situation is worth checking for. The threshold is the default lifetime of 5 minutes. A 12-minute test suite, for example, exceeds it. For workloads whose commands pass that mark, the recommended setting is the 1-hour cache duration.